Removing a person from a Claude Platform organization, or from its Claude Code workspace, ends the validity of the API key that person was using for Claude Code. A workspace key doesn't behave this way. The affected key was issued to that one user by Claude Code during sign-in, in a workspace where manual key creation from the Claude Console is unavailable. It is known as a Claude Code key.